Three weeks into planning, a university IT director notices that the question of spending limits for Claude Enterprise has come up in four meetings and been settled in none. Everyone assumes somebody else will make the call.

An ownerless decision like this is among the fastest ways to stall a Claude Enterprise rollout. Claude Academy's deployment course puts two steps ahead of all five rollout decisions (Structure & Identity, Access, Governance, Spend and Visibility). First, the administrator names who owns each decision. Second, the administrator runs an intake, a questionnaire that flags which decisions need extra attention at that particular company.

For the director, this means pausing the debate over numbers, writing a name beside each of the five decisions, and completing the intake. The spending question then goes to the person who can commit budget.